**Q: On our Macs, Claude Desktop on 3P chats fine through the proxy, but commands in tasks don't follow the PAC rules. The script is at `http://pac.example.com/proxy.pac`.**

The plain `http://` address is the cause. The sandboxed shell, where task commands execute, needs its own copy of the PAC (proxy auto-configuration) script, and macOS refuses to download that copy from such an address. The app and the agent (the Claude Code engine) are still proxied as the script directs, but the shell gets no copy.

Serve the script over `https://`. macOS accepts plain `http://` only when the host is one of these:

- a name with no dot in it
- a `.local` name
- a loopback address
- a private-network IPv4 address such as `10.0.0.5`